Code review on a shipping company's Java importer for Cowork transcripts turns up an enum parser that throws on unfamiliar values, plus a counter that logs every unusual record as "lost message." Both need changing for the Compliance API's local session messages endpoint (Claude Enterprise, sessions on users' machines).

The `provenance` field says how a message's content was captured. The importer should tolerate `provenance` types and reasons it does not recognize, so the parser needs a fallback branch. Records with `provenance` set count as present but unavailable or unverified, not as missing.

Markers that the endpoint generates and client-asserted messages (assistant history the client supplied) explain themselves with a leading bracketed `text` block:

```json
{
  "type": "text",
  "text": "[system prompt content not shown]",
  "truncated": true
}
```

The importer can store that block as a label on the record.